**Why the `FastMCP` import fails on version 2 of the MCP Python SDK**

A failing `from mcp.server.fastmcp import FastMCP` line is expected when version 2 of the MCP Python SDK is installed, since that version renamed `FastMCP`. The import belongs to version 1. Learners can run into the mismatch in the MCP tools lesson of the Claude Academy course "Claude with Amazon Bedrock", whose code was written for version 1 and needs an SDK held below version 2.